Devon is reviewing a pull request for a sales team's meeting tracker. The handler for the return from Zoom sign-in takes the authorization code and trades it for a token straight away, and he suspects a check is missing.

He has found a common mistake listed on the OAuth state-parameter page of the Zoom plugin, a partner-built Claude plugin in anthropics/knowledge-work-plugins: not verifying `state`. A callback that reads only `code` and exchanges it accepts any state, so the random value meant to stop Cross-Site Request Forgery (CSRF) goes unchecked. The correct handler compares it with the session copy first:

```javascript
app.get('/callback', async (req, res) => {
  const { code, state } = req.query;

  if (state !== req.session.oauthState) {
    return res.status(403).send('CSRF detected');
  }

  await exchangeCodeForToken(code);
});
```

Devon requests this change, so a mismatch returns 403 before any exchange.